**Can the desktop in the Anthropic Computer Use Demo be made bigger, say 1920 by 1080?**

It can. Two environment variables, `WIDTH` and `HEIGHT`, set the screen size, and you pass them in the `docker run` command. The demo's README uses those same dimensions as its example:

```bash
docker run \
    -e ANTHROPIC_API_KEY=$ANTHROPIC_API_KEY \
    -v $HOME/.anthropic:/home/computeruse/.anthropic \
    -p 5900:5900 \
    -p 8501:8501 \
    -p 6080:6080 \
    -p 8080:8080 \
    -e WIDTH=1920 \
    -e HEIGHT=1080 \
    -it ghcr.io/anthropics/anthropic-quickstarts:computer-use-demo-latest
```

The README separately recommends against sending screenshots above XGA/WXGA resolution. The demo's `computer` tool demonstrates how to scale images and coordinates from higher resolutions to the suggested ones.